Skipping the worker's confirmation when you stop a self-hosted Claude Managed Agents work item (beta) takes one option, and its syntax depends on the client. The option sets the item to `stopped` right away but doesn't shorten a running tool call, because the worker still sees the stop at its next heartbeat. The underlying field is `force: true`, written as follows:

| Client | Syntax |
| --- | --- |
| `ant` CLI | `--force` |
| Python | `force=True` |
| Java, Rust | `.force(true)` |
| C# | `Force = true` |
| Go | `BetaSelfHostedWorkStopRequest: anthropic.BetaSelfHostedWorkStopRequestParam{Force: anthropic.Bool(true)}` |